**Newest status event wins, with caveats**

For a dashboard that labels each open dynamic workflow run as running or idle, Claude Managed Agents (beta) supplies the answer in the run's most recent status event, though a run may not have one yet. A "running" label can mislead: the run may have no thread working, or it may have been paused after an interrupt and still appear to be running. The events come from the session's event listing when `types[]` includes `workflow_run.status_running` and `workflow_run.status_idle`.